**A "certificate changed" warning after consolidating gateway TLS**

After an operator moves a Claude apps gateway to a single certificate for its hostname, such as by terminating TLS one time at the ingress, a developer repeating `/login` in Claude Code may get the trust prompt a second time. The prompt then carries a warning that the certificate changed, which happens whenever the new certificate is not the one whose fingerprint Claude Code pinned earlier. Serving one certificate and signing in again is the repair for the TLS mismatch reported as `Cloud gateway sign-in was not completed`.